# Worked example: counting billed classifier runs in Claude Approvals

A team uses Claude Approvals, in public beta for Team and Enterprise organizations. Its policy names a custom classifier, `repo/change_risk`, which rates each pull request, and the policy file still says `mode: observe`. Any classifier run that calls a model is charged by tokens to the organization's usage credits. Here is one week, event by event.

**Monday.** A pull request opens ready for review and the classifier answers `low`. The run is billed, because observe mode doesn't exempt a custom classifier. Listing it under `advisory` wouldn't either.

**Tuesday.** On a large pull request the run reaches its time limit and ends by itself with nothing usable. The condition reads `incomplete`, and the run is billed even though it gave no answer.

**Wednesday.** A run is broken off, so the condition reads `error`, the value that also covers a run that fails to start or outlasts the check's wait. After an error, Approvals can restart the run on its own, more than once. Each of those runs is billed.

**Thursday and Friday.** Someone merges an edit to `def.yml`, then an edit to `prompt.md` the next day. After each merge, the classifier runs again at every open pull request's next evaluation. A pull request evaluated after both merges can be billed for two new runs, which is why both edits belong in a single pull request.

The two classifiers that come with Claude Approvals are charged on their own terms: `claude/diff` for each answer that calls a model, and `claude/code_review` as Code Review.